# Worked example: a contractor joins a channel that uses Claude Tag

A design team works with Claude, through Claude Tag, in the Slack channel `website-redesign`. A contractor is about to join as a Slack guest for a month, and the team wants Claude to keep answering.

**Before the guest arrives.** Priya is a Claude Tag admin, a permission that an Owner delegated to her on the Enterprise plan. On the channel's page she sets **How should Claude work in channels with guests** to **Channel only**. Her role allows that value and **Restrict**. **Full access**, which would keep the workspace's bundles, connectors and instructions along with repositories, memory and skills, takes an organization Owner. So does returning the channel to **Inherit** later.

**The guest joins.** Claude had been replying in this channel, and the contractor is its first guest, so Claude posts a short notice explaining how it responds while guests are present. It now answers with channel-only access. Instructions set on the channel itself still apply, and the contractor can read whatever Claude posts.

**A search request.** A designer asks Claude to find a discussion in another channel, and Claude won't do it. Where a guest is present, Claude doesn't search the workspace, look up people or channels, or read other channels, since the results could include content the guest can't see in Slack. Switching to **Full access** wouldn't change that. The designer asks again from a channel without guests.

**The guest leaves.** When the last guest is gone, Claude posts that it's back to the channel's usual setup. Both notices also appear under **Restrict**, but neither appears in a channel shared across workspaces or with another company.